**One grant for every channel**

Felipe runs operations for a chain of bike shops. Every store has its own Slack channel with Claude, and all of them should read the same product catalog in Google Cloud. He has been adding one IAM grant per channel by hand.

In the Google Cloud provider for a Claude Tag identity connection, an optional mapping, `attribute.org` = `assertion.tenant`, lets him grant roles to all of his organization's agents as one principal set, filled in with his project number, pool ID and organization ID:

```text
principalSet://iam.googleapis.com/projects/123456789/locations/global/workloadIdentityPools/claude/attribute.org/<your organization ID>
```

The `tenant` claim carries the same organization ID as the token's subject. The condition `attribute.org == "<your organization ID>"` is therefore the subject prefix check in claim form, admitting every agent in the organization.